The on-call runbook at a ferry-scheduling startup says to "check CloudTrail in the bucket's region," and the bucket that its Claude-powered rebooking assistant uses sits in Australia. That line points to the wrong place. When an Amazon S3 bucket serves as customer-owned storage for Enterprise Frontier Safeguards (EFS), a beta feature set up per workspace in the Claude Console, the log to open is AWS CloudTrail **Event history** in `us-east-2`, wherever the bucket itself lives. The corrected runbook has three steps. Switch to `us-east-2`, find the `AssumeRole` calls into the IAM roles that the EFS setup created, and confirm that every one comes from the Anthropic AWS account named in the setup file. In the Claude Console's setup files, that account is `804820989669`. A call from anyone else goes to the company's Anthropic account team.